**Q: Handing a slash command to another developer. What notes should I leave in the file?**

Use the MAINTENANCE NOTES template from the command-development skill in Anthropic's plugin-dev plugin for Claude Code. It is an HTML comment with seven sections: CODE STRUCTURE (line ranges and what each range does), DEPENDENCIES, PERFORMANCE, SECURITY CONSIDERATIONS, TESTING, FUTURE IMPROVEMENTS (TODO items) and RELATED FILES. A shortened excerpt of the sample shows the format:

```markdown
<!--
MAINTENANCE NOTES:

CODE STRUCTURE:
  - Lines 1-50: Argument parsing and validation
  - Lines 51-100: Main processing logic

FUTURE IMPROVEMENTS:
  - TODO: Add support for TOML format

RELATED FILES:
  - lib/parser.sh: Shared parsing logic
-->
```

The sample's TESTING section points to unit tests, integration tests and a manual test checklist.